**Aren't tool results trusted, since my own server sends them?**

*Everything in a Claude API request comes from my backend, so I figured Claude gives a `tool_result` the same authority as anything else I write. True?*

That assumption doesn't hold for instructions. Claude is trained to treat instructions appearing inside tool results as potentially untrusted third-party content. A `tool_result` is the block that returns a tool's output to Claude, and commands placed there get this treatment even when you wrote them yourself. In practice, Claude may refuse to act on the result, or it may ask the user to confirm the instructions that came from it. When you want to direct Claude, use a `user` turn after the `tool_result` block or, on supported models, a mid-conversation system message.